# Briefing: Licensing and Limits of the anthropics/skills Repository

**What it is.** Anthropic's GitHub repository anthropics/skills is a collection of skills, meaning folders of instructions and resources for Claude, that show what Claude's skills system can do. The range runs from art, music and design, through testing web apps and MCP server generation, to enterprise workflows such as communications and branding. Each skill sits self-contained in a folder of its own, with its instructions and metadata in a `SKILL.md` file.

**Licensing.** According to the README, many of the skills in the repository are open source under Apache 2.0.

**Document skills.** Four subfolders, `skills/docx`, `skills/pdf`, `skills/pptx` and `skills/xlsx`, contain the document creation and editing skills that power Claude's document capabilities under the hood. The README says these are also open source (Apache 2.0). Anthropic shares them with developers as a reference for more complex skills that are actively used in a production AI application.

**Disclaimer.** The README states in bold: "These skills are provided for demonstration and educational purposes only." It adds that some of the capabilities may be available in Claude, but the implementations and behaviors a user receives from Claude may differ from what the skills show. The skills are meant to illustrate patterns and possibilities.

**Required precaution.** The README tells users always to test skills thoroughly in their own environment before relying on them for critical tasks.